To say "Hello, Claude" as the user from a PHP application, build an associative array whose `role` is `'user'` and whose `content` is the text, then place it inside an outer array:

```php
[['role' => 'user', 'content' => 'Hello, Claude']]
```

Even one message sits inside that outer array. This array of `role` and `content` pairs is the shape that the Anthropic SDK for PHP takes for the named argument `messages` when `$client->messages->create()` is called on an `Anthropic\Client`.